**How a law firm or legal department can explore Claude**

A law firm or legal department that wants to find out how Claude would fit its work can write to its Anthropic account team at sales@anthropic.com, or it can go to the legal solutions page. Both options come from Anthropic itself, which sets them out for readers in the guide titled "Claude for the legal industry."